An author who wants the Model Context Protocol (MCP) Core Maintainers to review an idea usually has a working group carry it to them. The author compares the idea with the roadmap, raises it at a meeting or in the Discord channel of the group covering that area, and builds consensus before drafting. Preparation includes reading the design principles, building a prototype that satisfies the Prototype Requirements and, if the idea's shape permits, trying it as an extension first. This path earns working group sponsorship for a Specification Enhancement Proposal (SEP).